**Our org is on Legacy ZDR. Does that block bringing our own key?**

*We've been on legacy zero data retention for a while, and I figured a customer-managed key would layer on top of it. The attach call to our Claude workspace gets rejected. Am I missing a step?*

Yes. A customer-managed encryption key (CMEK) needs a workspace that retains data, and an organization on legacy zero data retention (Legacy ZDR) gets this refusal:

```text
CMEK keys can only be attached to workspaces in this organization that have inference data retention enabled.
```

The order of operations matters here. Switch the workspace to **Standard data retention** first, and attach the key afterward. Until the workspace retains data, Anthropic refuses the attachment.